A help-desk product sorts incoming tickets with Claude Haiku and summarizes long threads with Claude Sonnet. Both steps feed a database, and the developer currently splits Claude's free-text replies on colons to get the values out. She would like fixed fields from both steps while staying within those two model families.

Structured outputs fit here: this Claude Platform feature makes the response follow a JSON schema that accompanies the request. Four Sonnet models support it: `claude-sonnet-5-6`, `claude-sonnet-5-5`, `claude-sonnet-5` and `claude-sonnet-4-6`. Two Haiku models do as well: `claude-haiku-5-5` and `claude-haiku-4-5-20251001`.

With the Python SDK she can define one Pydantic model for ticket labels and another for summaries, pass each as `output_format` to `client.messages.parse` with a supported ID such as `claude-haiku-5-5` or `claude-sonnet-5-6`, and read the values from `response.parsed_output`.